# Help desk notes: "My session didn't start where I expected"

Users of Claude Desktop on third-party (3P) sometimes report that a new conversation opened on an unexpected model or effort level. These four cases are intended behavior. Begin by checking whether `alwaysStartWithDefaultModel`, the key that resets new work to the default model, is set.

**"New chats open on the model I tried yesterday."** With the key unset, the default model and its starting effort level hold only until the user selects something else, and later conversations and sessions follow that selection. From version 20.12914.0, a model selected on a project's page is an exception: it applies only to chats and tasks started there.

**"My project chat uses a different model."** With the key unset, version 19.28495.1 or later opens a new project chat on the model saved for new projects in **Settings**, if the administrator's list includes it. With nothing saved, the default model is used. When the saved model has left the list, the chat gets the default model or, from version 20.10192.0, the replacing model if one exists.

**"The key is `true`, but a second model kept my effort level."** From version 19.56994.0, Claude Desktop stores the level that a user picks for any model besides the default model and reuses it when the user next selects that model.

**"Code ignores the starting effort that IT configured."** The administrator's `defaultModelEffort` key sets the default model's starting level, but in Code it gives way to the `CLAUDE_CODE_EFFORT_LEVEL` environment variable or to `effortLevel` in Claude Code's settings. Ask whether the user has set either.